**Workshop handout: install and launch commands for four Anthropic SDKs**

Attendees of today's Claude API workshop may pick PHP, Ruby, Rust or Java. Authenticate first, either by signing in with the `ant` CLI (`ant auth login`) or by exporting `ANTHROPIC_API_KEY`. Then follow the block for your language.

*PHP.* Composer installs two packages at once, the Anthropic SDK and version 7 of Guzzle:

```bash
composer require "anthropic-ai/sdk" "guzzlehttp/guzzle:^7"
php quickstart.php
```

Your `quickstart.php` brings the SDK in through `require 'vendor/autoload.php';`.

*Ruby.* The SDK is published as the gem `anthropic`. Initialize the project, add the gem, and launch the script through `bundle exec`:

```bash
bundle init
bundle add anthropic
bundle exec ruby quickstart.rb
```

The script loads the gem with `require "anthropic"`.

*Rust.* The crate is also called `anthropic`. The starter program needs the Tokio runtime as well, with the `macros` and `rt-multi-thread` features switched on. Code goes in `src/main.rs`.

```bash
cargo new claude-quickstart && cd claude-quickstart
cargo add anthropic
cargo add tokio --features macros,rt-multi-thread
cargo run
```

*Java.* You need JDK 25 or later and Gradle or Maven on your `PATH`. The SDK is declared in the build file as `com.anthropic:anthropic-java`; look up the current version on Maven Central. Save the program as `QuickStart.java`, usually under `src/main/java/`, and start it with the command for your build tool:

```bash
gradle run
```

```bash
mvn compile exec:java -Dexec.mainClass=QuickStart
```

PHP and Rust are the two languages here whose setup names a second package beside the SDK: Guzzle for PHP, Tokio for Rust.